**Q: How is a TRES report analysis supposed to wrap up? Does it just stop after the last finding?**

It doesn't stop there. The tres-report-analyzer skill, which ships in the TRES Finance plugin for Claude Code and analyzes TRES report exports in XLSX format, directs Claude to close its findings summary with a brief note about what you can ask next. The skill's sample wording is: "I can drill into any specific asset or wallet if you want a closer look". That closing note follows the ranked findings (red flags, key metrics, notable items and action items) and points you toward a follow-up question, such as a closer look at one wallet or one asset.